**Won't a new signing key invalidate the checkpoints we've collected for the Access Transparency log?**

No, they survive a planned rotation. In the transparency log (beta), a checkpoint is a signed statement committing to all entries so far. A saved checkpoint remains a valid starting point because the append-only proof from it to a newer one does not depend on which key signed it. Archived checkpoints keep verifying too, since earlier keys stay in the verifier key set. With `axt-verify`, Anthropic's open-source verifier, pass an archive signed by a retired key with `--from-trusted` instead of `--from`. You also get warning: Anthropic announces a planned rotation and its switch date in the published key fingerprints at least 30 days ahead.